**Decision guide: is Code with Claude Tokyo relevant to you, and how could you take part?**

*Does the event fit your role?* Code with Claude, the developer event series that Anthropic hosts, is designed for software developers, engineers, and technical leaders who are building with AI. Anthropic says that newcomers to Claude and experienced builders will both find sessions tailored to their level.

*Are you building agents for production?* The Claude Platform topic area is the closest match. It covers how teams build production-grade agents on the Claude Platform, and its presenters are the engineers behind the platform and the companies shipping with it.

*Does your team use Claude Code heavily?* Look to the Claude Code topic area, which covers how teams run Claude Code at scale. Its listed subjects are long-horizon tasks, multi-repo work and parallel agents, along with the infrastructure around them.

*Could you attend in person?* In-person attendance is free, but space is limited and places were given by application. The Tokyo event page said that applications were closed and that accepted attendees would hear by email in early April.

*What if you had no place?* Anthropic announced a livestream, which is also free. Three events were to be streamed: San Francisco on May 6, London on 19 May and Tokyo on 10 June. Access required registration, and Anthropic said that it would send registrants details closer to the event.